The Coralogix plugin for Claude includes four tools for incidents and alerts: `list_incidents_v1`, `get_incident_details_v1`, `get_alert_event_details_v1` and `manage_alerts`. Its Claude marketplace listing names inspecting incidents and alert details as one of the things users can do through natural language. Two further tools on the same list are `manage_parsing_rules` and `get_datetime`.